Halfway through a proposal to speed up a library's catalog chat, Amara needs to say whether a longer cache duration is available for her Claude API setup, how it is set and what it costs. She has notes saved from an earlier project. The rule for Claude API latency work is to confirm a lever's availability, parameters, limits and price on its live documentation page before stating them, and to fetch the live pricing page before giving any dollar figure. She fetches the needed pages in one batch while reading the code. One fetch fails. She says so, falls back on a stored reference for prompt caching, and labels those facts "cached, not verified". A bare list of options, which states no such facts, would have needed no fetch.